**Security engineer asking: what identity risks come with downgrading self-hosted Claude Managed Agents, apart from data loss?**

Two deserve attention. The first is the sign-in issuer list. A rollback uses the configuration files from before the upgrade, and if their `auth.issuers` value stays as it was, one person might be able to pass as another. Replace it with the current value in the old files.

The second applies only to deployments that use workload authorization grants. For those, a rollback can lose the grants' credentials or bring back access that you removed. Grants have their own rollback rules, and you should read them before you continue with either a redeploy or a restore.